A fitness-coaching platform lets staff type a model's display name, and a helper function turns it into an ID for the Claude API. The helper formats every version with one decimal place, so "Claude Sonnet 5" gains a trailing zero and no longer matches a listed ID.

Aliases of current Claude models write the version with a hyphen where the display name has a dot: Claude Opus 4.8 is `claude-opus-4-8`. Whole-number versions carry no minor part at all, giving `claude-fable-5`, `claude-mythos-5` (verified organizations only), `claude-opus-5` and `claude-sonnet-5`.

The pattern helps with reading aliases, but IDs should never be guessed or constructed, because incorrect ones cause API errors. The helper can be replaced with a lookup built from the Models API in the Python SDK:

```python
ids = {m.display_name: m.id for m in client.models.list()}
ids["Claude Opus 4.8"]   # "claude-opus-4-8"
```